Every hour, a script at a cruise line saves the pass-or-fail state of the company's Claude security settings and compares it with the previous copy. The comparison shows that something moved, but never who moved it.

The script is rebuilding history from snapshots, and the Compliance API has a separate source for history. It exposes data from the Security posture page in claude.ai Organization settings in two ways. The Activity Feed answers what changed, when, and who changed it. Its activities cover attestations, which are people's recorded statements of how the organization stands on a control. The results endpoint answers what a control's result is at the time of the request, and it returns no history.

The cruise line, a Claude Enterprise organization, should read the feed for its change log and call the endpoint only for the "right now" panel.